`anthropic.messages.create` spans for a Message Batch can number more than one per request, because the Claude API can process a batched request more than once. Each of these OpenTelemetry spans is in its own trace. If an attempt fails and the API retries it, that attempt's span can have the status `ERROR` even though the request succeeds later. The batch's results have each request's outcome. With Full content, only the trace for the attempt that produces the result has the reply and the content on tool spans.